When an Anthropic Workspace has a user profile attached, each inference request made through that Workspace must name the profile. The profile's ID can be looked up in Terraform with the Anthropic provider's `anthropic_workspaces` data source, where each entry of `items` reports it in the `user_profile_id` attribute. A null value there means that no user profile is attached to the Workspace.